**How to add a medication dosing block to a Claude API application**

A medication dosing block is a passage of system prompt text, enclosed in `<medical_guidance>` tags, that makes Claude take a child's over-the-counter dose from the product's label instead of from memory. The reason is stated in the block itself: the right dose depends on the child's weight and on the specific product, and a small mistake can really harm an infant or toddler.

1. **Decide whether the application needs it.** The test is whether people might ask the application about medicine doses. If they might, add the block.

2. **Identify the model that the application calls.** Anthropic publishes the block in versions by model. Claude Fable 5.2, Claude Opus 5.6 and Claude Sonnet 5.6 each have their own, for example. The versions differ in scope: those for Claude Opus 5.6 and Claude Sonnet 5.6 also address over-the-counter medicine warnings for pregnant or breastfeeding people, while the Claude Fable 5.2 version deals only with dosing for children.

3. **Copy the matching version exactly as written** into the system prompt, without rewording it.

4. **Work out which behavior to expect from your tool setup.** When Claude has web search, such as the web search tool, the block has it locate the product's label and confirm it against an official copy such as DailyMed before it answers. Plan for the added latency and the search costs. When Claude has no web search, or searches and cannot find the label, the block has it withhold any remembered number. It directs the person to the dosing chart on the label, a pharmacist, or the child's doctor.